**Pull request description: publish metadata for Claude Managed Agents grants**

**Purpose.** Agents in Claude Managed Agents should be able to obtain access tokens for our MCP server with their own identity. Anthropic does this by sending a workload authorization grant (a short-lived JWT; beta, by request) to our token endpoint, which we verify before answering with a token. Anthropic finds that endpoint through the metadata that MCP authorization defines, so this change updates the metadata.

**Change 1: authorization server metadata.** These entries are added alongside any existing values:

```json
{
  "grant_types_supported": ["urn:ietf:params:oauth:grant-type:jwt-bearer"],
  "authorization_grant_profiles_supported": ["urn:ietf:params:oauth:grant-profile:wag"]
}
```

The first entry is needed. The second is optional and only advertises that we support workload authorization grants.

**Change 2: protected resource metadata.** We list two authorization servers. Anthropic uses the first one listed, so the server that verifies grants moves to the top.

**Note for the verifier's owners.** The token request's `resource` parameter carries the value from our protected resource metadata, here `https://mcp.example.com/mcp`. The verifier must confirm that it identifies an MCP server that the requesting customer is allowed to use.

**Confirmed before merge.**

- The MCP server implements MCP authorization, specification version 2025-11-25.
- It uses the streamable HTTP transport.
- Its URL is public, uses `https`, and is on the default port. The staging host on port 8443 does not qualify and is not used for this test.